Customer sentiment can compete with customer intent in Claude ticket routing. If a customer voices dissatisfaction, Claude might put addressing the emotion ahead of solving the underlying problem, and the ticket might be misclassified as a result. The fix belongs in the classification prompt: give directions on when sentiment should take priority and when it should not. A router calling `claude-haiku-5-5` through the Claude API can carry these directions in the same prompt that defines the classification task.